`added_scim_group_ids` and `removed_scim_group_ids` are optional arrays of strings on the `claude_insights_resource_access_updated` activity, which the Claude Compliance API returns from `GET /v1/compliance/activities`. That activity tracks a member's delegated Smart Reports scope, meaning the population the member is allowed to run usage reports on. The first array lists the directory groups that the change put into the scope, and the second lists the directory groups that the change took out of it. Neither field is required, so a reader of the feed should not assume that both are present.